Future Claude subscription costs can be offset by value left over from an annual Pro plan. Two conditions apply when upgrading to the Ultra plan: the leftover annual Pro balance has to exceed the Ultra price, and the billing address must match between the old subscription and the new purchase. When both hold, the remaining balance is issued as a credit to the user's account.